**Who's allowed to create organization-wide personal keys on Claude Platform, and is it the same group for service account keys?**

The groups differ. A personal Developer API key scoped to the organization, meaning one that acts as you and works in several workspaces, can be created by organization developers and organization admins.

A service account key, which acts as a service account instead of a person, can be created only by organization admins. An organization developer who needs one for a shared or unattended workload has to ask an admin to create it. Holding a workspace role such as Workspace Admin isn't enough for either of these keys, since both depend on the organization role.